**Once I've worked out an idea with Claude, can it produce the finished thing, like a deck or a spreadsheet?**

Yes, and it happens right in the conversation. In its November 20, 2025 article about the Claude apps, Anthropic said that when you're ready to build, Claude can run analysis and create polished documents, spreadsheets and presentations. It can also help you prototype websites and interactive tools in the same chat. File creation was among the recently shipped features, with memory and voice, that Anthropic said together make Claude a thinking partner.